**Do I need an allowlist of citation-capable models?**

*Our Python service lets users pick a Claude model from a dropdown. I was about to hardcode which ones can return source passages, since I figured only the Opus line does. What goes on the list?*

You can skip the allowlist. Citations, the feature that returns the document passages supporting Claude's claims, are available on every Claude model through the Messages API, and not only on Opus. The request below uses `claude-haiku-5-5`; `claude-sonnet-5-6` and `claude-opus-5-6` support citations as well.

```python
client = anthropic.Anthropic()

response = client.messages.create(
    model="claude-haiku-5-5",
    max_tokens=1024,
    messages=[
        {
            "role": "user",
            "content": [
                {
                    "type": "document",
                    "source": {
                        "type": "text",
                        "media_type": "text/plain",
                        "data": "The grass is green. The sky is blue.",
                    },
                    "citations": {"enabled": True},
                },
                {"type": "text", "text": "What color is the grass and sky?"},
            ],
        }
    ],
)
```

What matters is the API rather than the model: Claude Managed Agents does not offer citations.